**Q: PHP, Claude on Google Cloud, the Google managed one. Which class?**

Use `Anthropic\Vertex\Client` from the Anthropic PHP SDK, and create it with the static `::fromEnvironment()` method:

```php
$client = \Anthropic\Vertex\Client::fromEnvironment();
```

Check the namespace before you copy a class name, because the PHP SDK has two Google Cloud clients. The `Vertex` namespace goes with Claude Models on Google Cloud (Google managed). The class with Google Cloud in its name, `Anthropic\GoogleCloud\Client`, serves the other offering, Claude Models on Google Cloud (Anthropic managed), and that client is in beta. For the Google managed offering, the pairing is `Anthropic\Vertex\Client` with `::fromEnvironment()`.